Anthropic's docx skill lists several small gotchas for scripts written with docx-js, the `docx` npm library. Bullet lists are made with a `numbering` config that uses `LevelFormat.BULLET`, and a literal `•` is never inserted. An `ImageRun` requires a `type:` value such as `"png"` or `"jpg"`. A `PageBreak` must sit inside a `Paragraph`. Finally, `\n` is never used; text that belongs on separate lines goes into separate `Paragraph` elements.